Signing the JWT for a Zoom Video SDK token calls for a secret, which a developer obtains at Zoom Marketplace -> Video SDK app -> App Credentials. The partner-built Zoom plugin, in the GitHub repository anthropics/knowledge-work-plugins, names the variable for this purpose in its macOS environment variables reference: `ZOOM_VIDEO_SDK_SECRET`. The requirement there is written as "Yes (server only)", so the variable must be set and its place is the server, not the macOS desktop app.